**Q: I run a small lab at a nonprofit research institute and I've never set up anything like this. How do I get onto the Claude Team plan for scientists, and how long is the wait?**

Start an application as the principal investigator (PI) or lab lead on the program page, claude.com/programs/team-plan-for-scientists. Next comes verifying your eligibility, which means confirming your institutional affiliation. Most applications are reviewed within seven business days, though that timing isn't promised for every one. Once you're approved, you get an email, and you can set up your workspace and invite your group right away.